Cloud Audit Logs, specifically its Data Access logs, is what you enable to audit Files API requests on Claude Models on Google Cloud (Anthropic managed). Those logs can miss actions taken in the Claude Console, so covering Console activity requires turning on the Compliance API and reading its Activity Feed. Claude Platform on AWS has its own counterpart: AWS CloudTrail data events, which you also need to turn on.